A board-meeting minutes product has its admin federation rule enabled for two workspaces. The engineer has tried `--workspace-id` and then `ANTHROPIC_WORKSPACE_ID` on an `ant` CLI job, and neither gets the workspace into the token exchange.

In Workload Identity Federation (WIF) on Claude Platform, a workload exchanges its identity token for an access token under a federation rule. `ANTHROPIC_WORKSPACE_ID` is required only when that rule is enabled for all workspaces or more than one. The `org:admin` endpoints of the Admin API ignore the binding, so the workspace doesn't restrict what the token reaches.

The SDK and the CLI differ here. Unlike the SDK, `ant` passes `ANTHROPIC_WORKSPACE_ID` into the exchange only through a federation profile, and `--workspace-id` never reaches the exchange at all. The engineer gives the CLI a federation profile that sets `workspace_id` and sets `ANTHROPIC_PROFILE` to that profile's name.